`metadata` is the body parameter of Update Work Item, the beta Claude API endpoint `POST /v1/environments/{environment_id}/work/{work_id}`. It is a map of strings treated as a patch. A key given a string value is upserted, meaning created or overwritten. A key given null is deleted. When the field is absent from the body, the work item keeps its existing metadata. This body upserts the key `foo`:

```json
{
  "metadata": {
    "foo": "string"
  }
}
```